**Why doesn't my preparation script run when I open Claude Code?**

Priya wrote a script that prepares her team's build machine and attached it to the `Setup` event in Claude Code. A hook is a handler that Claude Code runs automatically at a specific point in its lifecycle. She typed `claude`, started chatting, and the script never ran.

That result is expected, because `Setup` doesn't fire on every launch. It fires only when a specific flag asks for it:

```bash
claude --init-only
claude -p --init "run the test suite"
claude -p --maintenance "summarize the cleanup"
```

The first form triggers `Setup` by itself. The `--init` and `--maintenance` flags trigger it in non-interactive mode, which is selected with `-p`. Priya added `claude --init-only` to her provisioning script, and the hook now runs whenever she invokes that command.